Most inference settings of a self-hosted Claude Managed Agents server come with a `CMA_INFERENCE__` environment variable, such as `CMA_INFERENCE__PROVIDER`. Custom request headers and per-model ID mappings for cloud providers do not. Each is a map that stays unset until you add it to the server's YAML settings file, the only place that can hold it. The key for headers is `inference.headers`, and the key for model IDs is `inference.model_id_overrides`.